**Five `SessionCreateParams.builder()` calls for a GitHub-backed session**

`SessionCreateParams.builder()` collects the settings of a new Claude Managed Agents session in Java. A session with a GitHub repository can be set up with five calls: `.agent(...)`, `.environmentId(...)`, `.asyncTools(...)`, `.addVaultId(...)` and `.addResource(...)`. The built object is then passed to `client.beta().sessions().create(...)`. The agent, environment and vault exist beforehand and are referenced by ID.

```java
var session = client.beta().sessions().create(SessionCreateParams.builder()
    .agent(agent.id())
    .environmentId(environment.id())
    .asyncTools(BetaManagedAgentsSessionAsyncToolsEnabledParams.builder().build())
    .addVaultId(vault.id())
    .addResource(BetaManagedAgentsGitHubRepositoryResourceParams.builder()
        .url("https://github.com/org/repo")
        .mountPath("/workspace/repo")
        .authorizationToken("ghp_your_github_token")
        .build())
    .build());
```